**Comparison: `is_enabled` and `auto_raise` on a Claude `SpendLimit`**

The `SpendLimit` object in the Claude platform's organization API is a configured cap on metered spend for one scope and period. Its `scope` field states what the limit applies to, as a tagged union on `type` whose variants each carry the identifier for their scope. `SpendLimitUserScope`, `SpendLimitSeatTierScope` and `SpendLimitRBACGroupScope` are among those variants.

Two of the object's fields, `is_enabled` and `auto_raise`, are read-only, and each varies for only one kind of limit.

| | `is_enabled` | `auto_raise` |
|---|---|---|
| Type | `boolean` | `SpendLimitAutoRaise` or `null` |
| Writable | No, read-only | No, read-only |
| Where it can vary | An `organization` limit | A Claude Enterprise member's per-user limit |
| Value on other limits | Always `true` | `null`, since they cannot have a raise |

The `is_enabled` field tracks extra usage. It reads `false` on an `organization` limit when extra usage is switched off for that organization. Switching extra usage off does not discard the limit's `amount`, the size of the cap. The amount is kept and takes effect again when extra usage is switched back on.

The `auto_raise` field holds the automatic raise on the limit, and it is `null` whenever the limit has none. A limit of any kind other than a Claude Enterprise member's per-user limit cannot have an automatic raise, so a non-null value appears only there.